**One Slack channel, two identifiers**

The same channel can show up as `C05HJKL6MNP` and as `slch_011CZkZmRt4vNq8sHbYw2KdX`. The first is Slack's ID, which the Claude Tag API returns inside `slack`:

```json
"slack": {
  "workspace_id": "T01ABCD2EFG",
  "channel_id": "C05HJKL6MNP"
}
```

The second is the API's own ID, recognizable by its prefix. Workspaces get `slws_`, Bundles (named sets of access) get `capp_`, and a Bundle's attachments, called targets, get `btgt_`. Only Claude Enterprise organizations can use this beta API.